Three flat sample inputs and one nested one add roughly 500 prompt tokens to a Claude API request. The estimate comes from two approximate figures: about 100 tokens for an example holding a few flat values and about 200 tokens for an example containing nested objects. Those figures apply to each entry of `input_examples`, the tool definition field that shows Claude how to call a tool.